**Preventing repeated Claude Security comments on "Re-run all jobs"**

Comments get posted a second time on "Re-run all jobs" if one small step is missing from the workflow. A scan's normal output is a single comment review, which neither approves nor requests changes and which states under its heading whether the check passes and for what reason, plus a small uploaded artifact serving as a receipt. The step to leave untouched is the final `Receipt` step in the sample pull request workflow of the Claude Security plugin for Claude Code:

```yaml
- name: Receipt ${{ steps.claude-security.outputs.receipt }}
  if: always()
  run: "true"
```